How little can a farmers' market organizer fill in to get a stall-booking helper saved today? She has not settled on instructions or tools, and she wants a placeholder to build the booking page around.

An agent in Claude Managed Agents, which is in beta with the header `managed-agents-2026-04-01`, requires just two fields: a human-readable `name` and a `model`. With a Python SDK `client`:

```python
agent = client.beta.agents.create(
    name="Stall Booking Helper",
    model="claude-opus-5-6",
)
```

Fields such as `system`, `tools`, `skills` and `metadata` are optional. A model ID string is enough for `model`. When she wants to choose settings too, the same field takes an object that holds `id` next to `speed`, `effort` and `inference_geo`:

```json
{"id": "claude-opus-5-6", "speed": "standard", "effort": "high", "inference_geo": "global"}
```

The create response fills in defaults for `model` fields she omits, such as `effort`.